**Batch API cost in the Claude Cookbook's triage test**

The Batch API, the Claude API's asynchronous processing option, halved the bill in a test from the Claude Cookbook's cost optimization guide (published August 9, 2026). Ten claim-triage requests were sent once synchronously and once as a batch. The synchronous run cost $0.7379 and the batch run cost $0.3653, which is 50% cheaper. Input token counts were identical in both runs (claim CLM-001 used 11452 input tokens each time), while output token counts varied from one run to the other.